Prediction is the way AI models like Claude work. Every output that such a model returns has a prediction process behind it. The statement covers AI models like Claude as a group and is not tied to one model version. Claude Academy breaks this process down in a 5-minute video called "What happens when you talk to AI?"